A tool call in the Claude Managed Agents beta can be handled in three ways, each tied to a permission policy type. Letting calls run unchecked is the job of `always_allow`. Making each call wait for your approval takes `always_ask`. Handing the decision to the server, which chooses among allowing the call, denying it and asking you, is the policy named `auto`.